**Q: Our services are in several languages. Which Anthropic SDK client should each use to send user profile IDs to Claude Models on Google Cloud (Google managed)?**

Use the SDK client built for Claude Models on Google Cloud (Google managed), in its latest version. You create it with `AnthropicVertex`, and these languages have their own names:

- C#: `AnthropicVertexClient`
- Go: `vertex.WithGoogleAuth()`
- Java: `VertexBackend`
- PHP: `Anthropic\Vertex\Client`
- Ruby: `Anthropic::VertexClient`
- Rust: `vertex::Client`

A user profile ID identifies the end customer that a request is attributed to. Pass it in the client's user profile argument, and the client sends it as the `anthropic-user-profile-id` header. Claude Models on Google Cloud (Anthropic managed) is a separate platform with its own SDK client.